**Sandbox chart reinstall commands**

The sandbox chart reinstall for self-hosted Claude Managed Agents deletes Helm's history and the objects that Helm can't update, installs the chart again, and restarts the deployments. It applies when GKE removed Agent Sandbox `v1alpha1` before the environment was switched. Run it from the top directory of your server's release archive:

```bash
kubectl -n cma delete sandboxtemplates,sandboxwarmpools --all
kubectl -n cma delete secret -l owner=helm,name=cma
helm install cma kubernetes/chart --namespace cma -f cma-values.yaml --wait
kubectl -n cma rollout restart deployment
```

Use the environment's own namespace, Helm release (also in `name=cma`), values files, and `--set` options. Update the owner references to `v1beta1` afterward.